Finance, legal, sales, and product teams at Anthropic serve as examples of how Claude Cowork can be deployed across a business function. Their cases appear next to those of customers who run Claude Cowork in production, so both in-house and customer use are represented. The document that collects these examples is Anthropic's guide "Deploying Claude across your organization: How Anthropic uses Cowork".